# Troubleshooting Entra sign-in in Claude Desktop on 3P

These entries concern the OS identity broker, the built-in Microsoft sign-in component on Windows and macOS that Claude Desktop on 3P can use for Microsoft Entra ID.

**`browserFallback` is set, but no browser opens.** Check each of these:

- The field must read `"browserFallback": true`, without quotes around `true`, inside the JSON object of `inferenceGatewayOidc` or `inferenceIdpOidc`, with the sign-in flow still `broker`.
- Versions before Claude Desktop 19.28495.1 ignore the field and use only the broker.
- The fallback covers a broker that is missing, reports a fault, or can't use your `issuer`. A user who cancelled the brokered sign-in, let it time out, or was offline gets no browser, which is expected.
- Microsoft Foundry and Workforce Identity sign-in never fall back.

**A signed-in user is asked to sign in again.** The app prompts when the broker can no longer renew the credential silently. Two example causes are a device that fell out of compliance and sessions that were revoked in Entra.

**Foundry still goes to `login.microsoftonline.com` after a flow change.** The broker, device-code, and browser flows for Microsoft Foundry all use that host. A GCC High or DoD tenant, which signs in at `login.microsoftonline.us`, can't change the host by picking another flow.

**A managed MCP server can't use the broker on a GCC High or DoD tenant.** Move it to the system browser. In the entry's `oauth` object, leave `tenantId` and `authFlow` unset, keep `clientId` and `scope`, and set `authorizationServer` to `["https://login.microsoftonline.us/TENANT_ID/v2.0"]`. Register the loopback redirect URI as well.